`extra_body` is one of three request options in the Anthropic Python SDK for values that the SDK's types don't document. It sends an additional body field, `extra_query` sends an additional query parameter, and `extra_headers` sends an additional header. When an extra value has the same name as a documented parameter, the extra value overrides the documented one. For security reasons, pass only trusted input data to any of the three options.